**Q: Our export button bounces through two redirects to a file host. Which address counts as the download's `url`, and can I name the saved file after it?**

For Claude's browser use tool (`browser_toolset_20260801`), the `url` in a `download_started` entry is the last address, the one that actually serves the file after redirects. The entry goes in `state_changes`, the list of side effects in the result's `browser_state` block.

Clean that address before using it anywhere. It comes from the remote server, so it's untrusted, and after redirects it often carries signed credentials in the query string. The API renders `url` into text that Claude reads, so remove any query parameters you don't want in Claude's context. Sanitize the value before you report it, and likewise before you use it in a filesystem path.